Team mode, meaning a Claude Opus 5.5 lead at `medium` effort that may start helpers, was quick on the DRACO research benchmark even with no time prompts: about half a single agent's time on the typical task, at 3.3 points lower (95% interval 2.1 to 4.6 lower). Giving it the time-matters sentence and elapsed-time clock removed another 17% of time and 20% of cost, for 1.6 points (95% interval 0.3 to 2.8 lower). On Humanity's Last Exam, typical time shifted 3% or less and the score didn't clearly change.